**Are the version and workspace headers mandatory when creating an action URL?**

A colleague told me that every call to `POST /v1/user_profiles/{user_profile_id}/action_urls` on the Claude API has to include a workspace header. I'm writing a small wrapper and want to know which headers to mark as required.

**Answer:** Your colleague is mistaken about that one. The Create Action URL endpoint, which creates a link that sends a user profile's end customer to the Verification Portal, accepts two string headers, and both are optional: `anthropic-version` and `anthropic-workspace-id`. Your wrapper can treat each of them as an optional string. When you do send the version header, it looks like this:

```
anthropic-version: 2026-10-21
```